`/review-contract` is the contract analysis command of the LegalZoom plugin, which is listed in the Claude plugin marketplace. The command takes a contract in any of three forms: a PDF, a DOCX document, or text pasted in directly. A user supplies the contract in one of those forms and types:

```
/review-contract
```